**Session resources in Claude Managed Agents: adding, listing and detaching in Java**

A resource is something attached to a Managed Agents session, such as an uploaded file or a GitHub repository. The Anthropic Java SDK groups the operations on an existing session's resources under the beta namespace `client.beta().sessions().resources()`, and the parameter classes `ResourceAddParams` and `ResourceDeleteParams` both live in `com.anthropic.models.beta.sessions.resources`.

Adding takes the session ID as its first argument. A previously uploaded `file` can therefore join a session that is already open. The response carries a new resource ID with the prefix `sesrsc_`, for example `sesrsc_01ABC...`.

Listing returns entries that form a discriminated union, meaning that each entry holds one of several variants. Code tests the variant first, unwraps it, and then reads `id()` and `_type()` from the unwrapped object.

Deleting reverses the argument arrangement of adding: the resource ID comes first, and the session ID travels inside the params object.

```java
var resource = client.beta().sessions().resources().add(session.id(), ResourceAddParams.builder()
    .betaManagedAgentsFileResourceParams(BetaManagedAgentsFileResourceParams.builder()
        .fileId(file.id())
        .build())
    .build());

var listed = client.beta().sessions().resources().list(session.id());
for (var entry : listed.data()) {
    if (entry.isFile()) {
        var fileResource = entry.asFile();
        System.out.println(fileResource.id() + " " + fileResource._type());
    } else if (entry.isGitHubRepository()) {
        var repoResource = entry.asGitHubRepository();
        System.out.println(repoResource.id() + " " + repoResource._type());
    }
}

client.beta().sessions().resources().delete(resource.id(), ResourceDeleteParams.builder()
    .sessionId(session.id())
    .build());
```

In this sequence, the `sesrsc_` value returned by `add` is the one later handed to `delete` to detach the file from the session.